**Q: We're proxying Claude API streams through a Go service, so no Anthropic SDK. My plan was to read the body as newline-delimited JSON, one object per line. Will that work?**

No, because the body isn't NDJSON. Over raw HTTP, the Claude API streams Server-Sent Events (SSE). Every event takes two lines: an `event:` line with the event's name, then a `data:` line with a JSON payload. For example:

```
event: content_block_stop
data: {"type":"content_block_stop","index":0}

event: message_stop
data: {"type":"message_stop"}
```

Only the part after `data:` is JSON, so strip that prefix before decoding. The payload's `type` repeats the name on the `event:` line, which lets your Go code dispatch on either one.